**Q: I want Claude to be able to do something new on its own, without anyone pressing a button. Which MCP piece do I build?**

Build a tool. Of the three core server primitives in MCP (Model Context Protocol), tools are the one meant for giving Claude additional capabilities that it can use autonomously. A tool is a function on your MCP server, and Claude decides when to call it and then uses the result directly in its task. That matches what you describe, since no click is needed to set it off. The other two primitives put someone else in charge: resources are fetched when your application code chooses to fetch them, and prompts are predefined workflows that wait for a user action such as a button click or slash command.